`_json()` exposes the raw JSON value of a Claude Managed Agents session event in the Anthropic Java SDK (sessions are under `client.beta()`). Events come in several variants, such as agent messages and idle status events, and the `id` field that they share is read from this raw value. The code converts it to a map with `asObject()`, looks up `"id"`, and extracts the string.

```java
import com.anthropic.core.JsonValue;
import java.util.Map;
import java.util.Optional;

Optional<Map<String, JsonValue>> obj = event._json().orElseThrow().asObject();
String id = obj.orElseThrow().get("id").asStringOrThrow();
```

`JsonValue` comes from the `com.anthropic.core` package.